Priya runs IT for a regional architecture firm and plans to replace the key that staff laptops use to reach the company's model gateway. Several laptops belong to surveyors on long leave and have been switched off for weeks. She intended to revoke the old key the moment the new one went live.

Her Claude Desktop fleet gets its configuration from a bootstrap server, an HTTPS endpoint the firm hosts that returns each user's settings as JSON. Inference credentials are among the settings that take effect only after the app restarts. When rotating one, Priya should keep the previous credential valid until the whole fleet has relaunched. For devices that are off, that means keeping it valid until their next launch, so the surveyors' laptops determine when she can revoke the old key.